**Q: Our latency toggle flips Claude's thinking to `"disabled"`, and those calls began returning 400 after we added `block_binding`. Which model allows both?**

None does. On the Claude API, `block_binding` (the beta object under `thinking` that controls the preserved-thinking check) combined with thinking type `"disabled"` is a 400 on every model, even with the `thinking-binding-controls-2026-08-01` header present. This shape always fails:

```json
"thinking": {"type": "disabled", "block_binding": {"prefix_mismatch_behavior": "drop_block"}}
```

Changing models won't help, so fix the toggle: whenever it disables thinking, omit `block_binding` too. If those requests are part of a preserved-thinking measurement, replay them with type `adaptive`, which doesn't change the check's verdict.